**Design note: an internal lookup tool on Claude Managed Agents**

*Goal.* Let an agent query our internal fulfillment system through a custom tool, which is a tool our code executes when the agent calls it.

*Placement.* The tool runs in our self-hosted sandbox worker. Since that worker sits inside the sandbox, the tool's reach equals what we configure there: internal services, credentials and network egress, with nothing added. We will give the sandbox access to the fulfillment system.

*Release status.* Managed Agents is a beta feature whose beta header is `managed-agents-2026-04-01`. Both the Claude API and Claude Platform on AWS support it in beta.

*Retention.* Sessions are stateful resources, and a transcript is kept until we delete it. Managed Agents does not qualify for zero data retention (ZDR). The one exception is self-hosted Managed Agents under Legacy ZDR.

*Google Cloud variant.* Running on Claude Models on Google Cloud (Anthropic managed) would change the worker. We would write it ourselves, use Google Cloud credentials in place of the environment key, and send a `user.custom_tool_result` event for each custom tool result.

*Permissions.* Custom tool calls come with a permission outcome. In the SDK versions listed for this behavior, the SDK worker acts on that outcome for us. A hand-written worker, such as the Google Cloud one, must be built to do likewise.